Local actors, rather than large organizations, are where one humanitarian group wants the benefits of AI to end up. "The way we most want to influence where AI goes in humanitarian work is pushing the benefits outward to local actors, rather than keeping them inside large organizations," its AI Solutions and Delivery Manager told Anthropic. The speaker was Nayid Orozco, and the group is Prosper Global.